Scheduled deployments in Claude Managed Agents accept `async_tools` on create and also on update, unlike sessions, where the field is create-only. Each run's session copies the deployment's value, so a change takes effect from the next run. The check that models support async tools (the feature that keeps an agent working during tool calls) runs at two moments for a deployment: when you turn the setting on, and when you change the agent while the setting is on.